**I keep my diagrams in Eraser. Is there a way to work on them from Claude without switching apps?**

Yes. Eraser has a listing in the Claude marketplace, at claude.com/marketplace/plugins/eraser, that connects Claude to your Eraser workspace. According to the listing, it lets you generate, create, read and update diagrams, documents and files in that workspace directly from Claude. Its one-line summary is "Generate, manage, and update Eraser diagrams and files". The coverage goes beyond diagrams, since documents and files are named alongside them. The marketplace page has an "Add to Claude" button for adding Eraser.